**Exact 4.x model IDs for the thinking-with-tools tutorial**

*My config has an allowlist. I typed `claude-opus-4-5` from memory and wondered whether Sonnet 4.5 belongs there too. Which 4.x IDs does the tutorial support?*

Anthropic's Claude API tutorial on thinking across tool calls supports six 4.x models:

- `claude-opus-4-8`
- `claude-opus-4-7`
- `claude-opus-4-6`
- `claude-sonnet-4-6`
- `claude-opus-4-5-20251101`
- `claude-haiku-4-5-20251001`

Two of the IDs carry a date suffix, so the supported Opus 4.5 entry is `claude-opus-4-5-20251101`. The only 4.x Sonnet among them is `claude-sonnet-4-6`. The tutorial's own Python code runs on a newer model, calling `client.messages.create` with `model="claude-opus-5-6"` and `max_tokens=16000`.